**Q: I've built a few html-plan pages now. Is there a way to show a warning only when the reader picks a particular answer?**

Put `data-if="name=value"` on the element. In html-plan pages it works on any element and shows that element only under the matching answer to a control in a `doc-ask`, the decision block. Besides `=`, it supports `!=`, `~` for contains, and `&&`. The html-plan skill says to use it for consequences of a decision.

```html
<div data-if="retry=no"><doc-note tone="warn">Then claim 4 fires on the first failure.</doc-note></div>
```

This warning note appears only while the control named `retry` has the value `no`.